**Bringing a different tool into parallel Claude Code work**

You may want some tool other than Claude to take part while Claude Code runs several tasks at once. It can't fill a worker's role, because workers are always Claude sessions, whether you use projects, dynamic workflows, agent teams, agent view, or subagents. The way to include it is to make it available to Claude, and the mechanism for that is an MCP server.